"It's right here on my screen," says Lena, an architect, when Claude can't locate her site survey report. She saved the file to her laptop's desktop that morning and asked Claude to summarize it.

Claude's Microsoft 365 connector searches documents kept in OneDrive and, with a work or school account, SharePoint. Its access is delegated, meaning Claude can read only what her Microsoft 365 account can already read. When a document that definitely exists doesn't turn up, two checks apply. Lena should confirm that she can open the document directly in Microsoft 365, and she should make sure it is stored in SharePoint or OneDrive and not only on her computer. Her report lives solely on the laptop, so she uploads it to OneDrive. A recently uploaded file can take time to index, so she may need to wait before asking again.